**Q: The approve call says `connector_unavailable`. I assume that, like the other errors, I should ask our owner to enable it in claude.ai?**

An owner can't help with this one. HTTP 400 with `connector_unavailable` from the Admin API's Approve Connector Request endpoint (`POST /v1/organizations/connector_requests/{directory_connector_id}/approve`) means the connector cannot be enabled for your organization through the API or in claude.ai. The connector directory may no longer list it, for example, or may not offer it to your organization.

Deny the Connector Request instead, so that the members waiting on it are answered. That differs from `connector_requires_setup`, `connector_previously_removed` and `legal_attestation_required`, where an owner can enable the connector in claude.ai.

The Connectors API is in beta, needs the `anthropic-beta: ce-connectors-2026-09-16` header, and is limited to Claude Enterprise organizations without HIPAA readiness enabled.